**Asana connector for Claude**

The Asana connector is listed in the Claude marketplace on claude.com, where it is described as a way to "Connect to Asana to coordinate tasks, projects, and goals." Once connected, it gives access to Asana's Work Graph directly from Claude. Four kinds of action are named for that access: searching, creating, updating and tracking. They apply to tasks, projects and goals. The listing page carries an "Add to Claude" link.